A salesperson at a newly launched firm is the only one answering inquiries, and they are arriving faster than she can reply. She fears that prospects left waiting will simply call a competitor.

Elli Rader, Chief Revenue Officer of Blank Metal, was in that position. For a while she was essentially a one-person business development (BD) operation at the AI-native engineering firm, which was founded in 2025. Asked by Anthropic what was at stake as leads came in, she said that without Claude the firm "just simply wouldn't have been able to handle the volume of leads." Clients would have been very frustrated at not getting a fast response, she said, and would have gone elsewhere.

Her reasoning was that a new company must build strong relationships with the people coming to it and can't afford to slip in BD operations. She called Claude "an absolute lifesaver."